**Is it safe to tweak our OAuth app while we wait on Anthropic?**

*Q: Hi all! We asked for our connector to be reviewed so new users get the "Continue with Claude" option, and now we have a little downtime. I figured I'd tidy up the OAuth app meanwhile. Any reason to hold off?*

A: Yes, there is a catch. If your change starts a review of the OAuth app, it cancels the open connector review request for sign-up from your connector, which is part of the Sign in with Claude beta. Your connectors would go back to **Test link only** or **Not approved**, and you would have to submit the request again once the app's review ends. If the cleanup can wait, leave the app unchanged while the connector request is open.